**Recurring runs, no human or external trigger. Supported in Claude Managed Agents?**

Yes, through scheduled deployments. A scheduled deployment runs an agent on a cron schedule, and as a result the agent starts its sessions by itself. Nobody has to create each session by hand, and your application doesn't need to fire a request at the appointed time. It fits any job that repeats on a timetable you can express as a cron schedule, such as a morning digest of open issues or an end-of-month cleanup. Choose it whenever the requirement is that a Claude Managed Agents agent begins work on a recurring basis.